A tutoring startup's developer, Sam, serves two kinds of material from a Model Context Protocol (MCP) server: handouts meant for students to read and reference notes meant for the AI model. He tried tagging them with words like "student" and "model".

The `audience` annotation in MCP specification 2026-07-28 expresses this, but it has a fixed vocabulary. It is an array naming the intended audience or audiences of a resource, and only `"user"` and `"assistant"` are valid values. A handout would carry:

```json
"annotations": { "audience": ["user"] }
```

Reference notes would use `["assistant"]`, and material useful to both, such as a glossary, would use `["user", "assistant"]`. Like other annotations, `audience` is an optional hint that clients can use to filter resources.